**Q: Icons and website link in MCP: server-only?**

They are not limited to servers. The Model Context Protocol proposal SEP-973 (created 2025-07-15) says that its new metadata, the optional `icons` and `websiteUrl` fields, can be used by both servers and clients for all implementations. The impression that it is a server feature probably comes from the proposal's own forecast, since it expected the first use to be for server-provided implementations. That was an expectation about adoption, not a restriction, so under the design as accepted a client may describe itself with icons and a website too. The current MCP specification and its changelog hold the authoritative requirements.